**We're on an Enterprise plan, and I'd like an outside contractor to see a doc I wrote in Claude Docs. I can share with colleagues fine, so what's different?**

On Team and Enterprise plans, Claude Docs lets you invite specific people or a group, or share with everyone in your organization. Going outside the organization is a separate matter: it works only when an Owner allows it. Enterprise plans add one more wrinkle, since email invitations are off by default there. If you can't invite your contractor, ask an Owner of your organization about allowing outside sharing and email invitations.